**Designing a table for file classifications**

A data engineer at a logistics company loads Claude Enterprise file records into a warehouse. Her first schema has one text column for a file's classification, and she wants to check that against the real response before running a migration.

One column is too little. The Compliance API returns Microsoft Purview sensitivity labels (MIP labels, in beta for Claude Enterprise organizations) in an object named `purview_sensitivity_labels`, which has a `type` and a `labels` array:

```json
{
  "purview_sensitivity_labels": {
    "type": "found",
    "labels": [
      {
        "label_id": "1e5447a7-0548-4856-b1af-4c253c3ad016",
        "entra_tenant_id": "f44a5b26-9898-45b5-9cf1-e62a1a758d3c",
        "set_at": "2026-09-30T14:02:11Z",
        "has_protection": false
      }
    ]
  }
}
```

The `type` field says whether Anthropic read the labels, and `labels` holds the entries it found. A schema that fits stores `type` on the file row and puts the entries in a child table, one row per label, with columns for `label_id`, `entra_tenant_id`, `set_at`, and `has_protection`.